**Q: Surely moving our long release procedure from CLAUDE.md into a skill saves nothing? I assumed Claude Code loads every skill in full at startup anyway.**

That assumption is wrong, and the move does save context. A skill is a procedure or piece of team knowledge stored at `.claude/skills/<name>/SKILL.md`. For a skill that Claude can start on its own, Claude sees only the name and description in every session. It reads the full file only when the task calls for it.

`CLAUDE.md` works differently: Claude Code loads it into every session, so each line takes some attention on every task. A long release procedure kept there weighs on an unrelated bug fix, while the same procedure kept in a skill does not.